**`checkout` and `mount_path`**

`checkout` and `mount_path` are fields of the `github_repository` resource, which clones a repository into a Claude Managed Agents session (beta `managed-agents-2026-04-01`) on an Anthropic-hosted `anthropic_cloud` environment. `checkout` pins either a branch or a commit. `mount_path` overrides the default mount location, `/workspace/<repo-name>`. The Python resource below pins `main` and sets no `mount_path`, so it mounts at `/workspace/claude-cookbooks`. `GH_TOKEN` holds a GitHub token.

```python
{
    "type": "github_repository",
    "url": "https://github.com/anthropics/claude-cookbooks",
    "authorization_token": GH_TOKEN,
    "checkout": {"type": "branch", "name": "main"},
}
```